**Cached turn versus 1-hour rewrite, four models**

Prompt cache reads and 1-hour rewrites sit far apart in price. Anthropic priced both at list prices in October 2026, on a prompt just over 100,000 tokens with `max_tokens` at 16. The rewrite is the first 1-hour request that adds a turn to a conversation cached at 5 minutes.

| Model | Turn that read the cache | Rewrite |
| --- | --- | --- |
| Claude Fable 5.1 | $0.026 USD | $2.01 USD |
| Claude Opus 5.5 | $0.020 USD | $0.80 USD |
| Claude Sonnet 5.5 | $0.010 USD | $0.40 USD |
| Claude Haiku 5.5 (long context prices) | $0.005 USD | $0.10 USD |